To keep an agent's online research within chosen sites, or away from certain ones, a developer using Claude Managed Agents (beta) can apply an allowlist or a blocklist of domains. That limit is an option on the web search and fetch tools, the built-in category through which Claude searches the web and pulls content from URLs. Setting a list is not required in order to use these tools.